Three locations are tried in order to find the bookkeeping script for a siege run, each used only when the placeholder before it was left unfilled:

```
${CLAUDE_SKILL_DIR}/scripts/ledger.py
${CLAUDE_PLUGIN_ROOT}/skills/siege/scripts/ledger.py
**/skills/siege/scripts/ledger.py
```

The last is a Glob pattern searched under ~/.claude, with the newest match winning if there are several. The script, run with python3, is ledger.py from the `/math-proof:siege` skill of Claude Code's math-proof plugin.